**If I add a vendor's site to `allowed_hosts` in my Claude Managed Agents environment, only the web tools can reach it, correct? The sandbox itself stays closed off?**

No. A host named in `allowed_hosts` is open to the sandbox as well as to `web_search` and `web_fetch`, so treat each entry as access for both.

The list matters because of how `limited` networking works. In an environment with that mode, the two web tools reach only the hosts in `allowed_hosts`. With none listed, `web_search` returns no search result and `web_fetch` returns no page, even when the agent has both tools at `enabled: true`. List the sites that the job reads, keeping in mind that each listed host also becomes reachable from the sandbox.